**What a Claude Opus 5.6 time estimate assumes**

A time estimate from Claude Opus 5.6 is the model's rough figure for how long its own work will take. Nothing has to be added to the system prompt to get one, and the question can cover one task or an entire roadmap. The figure usually rests on the assumption that the model itself does the work. When people will carry out the work, state that in the prompt.